**Reaching a host in srt without listing it in `allowedDomains`**

A process sandboxed by the Anthropic Sandbox Runtime (srt) can be given requests to a host that is absent from `allowedDomains`, provided the host appears in `network.allowRead` or `network.allowWrite`. Once a host is in one of those lists, any request to it that falls outside both is asked about, and an `allowedDomains` entry for it changes nothing about that. The domain allowlist keeps one role for these hosts: masked credentials continue to follow `allowedDomains`, not the two request-rule lists.